A bookkeeper keeps client invoices in folders on her Mac and uploads them to Claude one at a time. She has heard that Claude can work with files on the computer directly and wants to know how to switch that on.

She needs to install a desktop extension, a connector that runs locally on her computer through the Claude Desktop app. The web interface won't do for this. The steps are:

1. Download and install the Claude Desktop app.
2. Open the app and navigate to **Settings > Extensions**.
3. Browse the available extensions and click **Install** on the one she wants, such as local file access for reading and organizing documents.
4. Follow any additional setup steps specific to that extension.

Desktop extensions work with macOS or Windows, so her Mac is suitable.